**Q: What makes the tax-prep skill in Anthropic's small-business plugin kick in?**

Its listed trigger phrases are "quarterly taxes," "estimated tax payment," "how much should I set aside," "1099s," "1099-NEC," "W-9s," "year-end tax prep" and "get my books ready for my accountant." The skill also names two broader triggers. One is any phrasing that suggests a tax deadline is coming. The other is a question about net profit or year-to-date (YTD) income that sounds like worry about a tax bill. There is one exception. An owner who says the period's books are already closed is routed directly to `tax-season-organizer`, the skill that calculates the estimate or builds the 1099 list, rather than through tax-prep.